**Questions and answers about `/claude-api latency-optimize`**

**What is it for?**
It is a subcommand of the claude-api skill that starts a workflow for reducing the time per completed task in an application built on the Claude API.

**What can follow the subcommand?**
A path, a change to try, a target or a question. That text is taken as the request, and work begins from it without asking again:

```
/claude-api latency-optimize try streaming in the chat handler
```

A latency request phrased in ordinary words, with no subcommand, is read in the same way.

**Is a full audit always performed?**
No. Getting one question answered, trying one idea, receiving a list of options, being linked to the right page and running an unattended search are all intended uses. The work adapts to the way the project already tests and measures things.

**Which parts can the user decide?**
The user picks which changes get examined, how deep the work goes, how often check-ins happen, what form the answer takes and when to stop. Six ground rules are fixed regardless of those choices, because they protect the result.

**Will files be edited?**
That depends on the wording. With the user present, "make it faster", "find what you can" or an idea to try already permits edits to the working tree. The edits stay uncommitted and come one at a time or each as its own patch, so any of them can be reverted alone. A bare subcommand, a question, a request for links or "change nothing" permits no edits; the diff is described and offered instead.